Jonas, a consultant, has Claude Code keep a project status page current, and he has shared that page with a client at another company. He had already allowed updates without questions, so he is surprised when Claude Code stops to ask before changing it.

The page is an artifact, and his standing permission is an allow rule, an entry that lets an action proceed without a prompt. Claude Code 2.1.323 (November 12, 2026) changed artifact updates to ask first, even under an allow rule, in two situations: when people outside the user's organization can see the artifact, or when Claude can't check who can see it.

Because Jonas's client is outside his organization, the first situation applies. His rule isn't broken and needs no rewriting. He reads the request and approves the update when he is ready for the client to see it.